**Every morning I type the same review prompt into Claude Code. Surely I can automate that?**

Claude Code's scheduling options, known as scheduled tasks, run prompts on a recurring schedule, and a daily review is a typical use. The schedule is the trigger, and setup consists of picking a frequency. Scheduled tasks can run in three places: the command-line interface (CLI), Claude Code Desktop, or the cloud. They fit recurring automation driven by time. If you want Claude to respond when something happens, such as a CI failure or a chat message, Channels is the feature that pushes those events into a session.